**Q: Agility CMS MCP server: which tools look up instances, locales, sitemaps and pages?**

The Agility CMS MCP server's discovery and lookup tools, as named in its Claude marketplace listing, include these eight:

- `get_available_instances`
- `get_current_user`
- `get_locales`
- `get_containers`
- `get_sitemap`
- `get_sitemaps`
- `get_page`
- `get_page_models`

Note that `get_sitemap` and `get_sitemaps` are two separate tools, one singular and one plural. The listing describes this part of the workflow as discovering instances, locales, containers and sitemaps. These tools are among the 27 that the listing says cover the full authoring and publishing workflow in Agility CMS, a headless content management system.